The false-positive sweep is the third of five scrutiny gates in the propose-detectors step of the fraud-detection skill, part of Anthropic's anthropics/healthcare repository. It takes the SQL predicate of a candidate detector and runs it against the clean claims in the corpus. If the predicate produces one or more hits on those claims, the candidate is rejected as a deterministic detector proposal.